**Q: I thought every entry in the Claude API `tools` array took `strict`. Can't I set it on my MCP connector entry, and restrict its callers while I'm there?**

Neither property is available there. The MCP connector's `mcp_toolset` entry is excluded from `strict`, which makes tool names and inputs follow your definitions, and from `allowed_callers`, which restricts who can call a tool.

You can still put `cache_control` on it to set a prompt-cache breakpoint. On-demand loading with `defer_loading` is available too, handled through the MCP toolset configuration.

The MCP connector is a server tool that needs a beta header, sent in `anthropic-beta`. Use whichever one your platform accepts: `mcp-client-2026-11-21`, `mcp-client-2026-09-15` or `mcp-client-2025-11-20`.